Henrik administers a university's Claude Enterprise organization. The campus network team is renumbering several buildings, and he wants an automated job to rewrite the organization's list of permitted address ranges. He needs to know which key to hand that job.

The job will call the Claude API's Replace IP Allowlist endpoint, `POST /v1/organizations/ip_allowlist`, which overwrites the IP allowlist with a new list. In a Claude Enterprise organization, the accepted credential is an organization-level Admin API key with the `write:ip_allowlist` scope. Henrik should check both properties: the key is organization-level, and it carries that scope. Claude Console organizations have a different set of accepted credentials.

The IP Allowlist API is in beta, so the job also sends `anthropic-beta: admin-ip-allowlist-2026-10-22` on every request. Without that header the call returns `404`.